Beekeepers who use a hive-monitoring service want seasonal weight trends worked out and saved as a file. The developer's first plan was to have Claude write a script, then run it on a machine he would set up and isolate himself.

The code execution tool (`code_execution`) on Claude Platform removes that machine from the plan. It runs Python and Bash code in a sandboxed container to analyze data and generate files. Because it is a server tool, Anthropic's infrastructure does the running and his application needs no handler code.

He sees the results directly, with one exception: when Claude calls the tool in the same group of parallel tool calls as one of his client tools, which are tools his application runs. Server tools can also carry usage-based charges. The bash tool is a different choice, since it is a client tool that his application would have to execute.